# How to supply custom false positive filtering to the Claude Code Security Reviewer

The Claude Code Security Reviewer is a GitHub Action, kept in the repository anthropics/claude-code-security-review, that uses Claude to analyze code changes for security vulnerabilities. A false positive is a reported finding that is not a real vulnerability. The action's `false-positive-filtering-instructions` input accepts an organization's own filtering criteria, so the analysis can be tailored to its security requirements, technology stack and threat model. The repository's README recommends using the Claude Security plugin's GitHub Action instead of this action.

**Step 1. Create a text file.** The documentation uses `.github/false-positive-filtering.txt` as its example path.

**Step 2. Write the three main sections in plain text.**

- HARD EXCLUSIONS lists patterns that should be automatically excluded from findings.
- SIGNAL QUALITY CRITERIA holds questions for assessing whether a finding represents a real vulnerability.
- PRECEDENTS gives specific guidance for security patterns that are common in your environment.

**Step 3. Reference the file in the workflow.** The path goes under `with:`:

```yaml
- uses: anthropics/claude-code-security-review@main
  with:
    false-positive-filtering-instructions: .github/false-positive-filtering.txt
```

**Step 4. Track the file and have it reviewed.** The documentation recommends keeping the instructions in version control, so that changes to them are tracked alongside the code. It also recommends that the security team review and approve the instructions.